An application built on Claude or another language model can look up material related to a user's prompt in an external knowledge base or document set, then pass that material into the model's context window alongside the original query. Retrieval comes first and happens at runtime; generation follows, guided by what was found. This pairing of retrieval and generation is called retrieval augmented generation, or RAG.